**Q: Can I paste a snippet from another app into my Claude widget on Android? Any cap?**

Some custom Claude for Android widgets accept text, up to 500 characters at a time. You can type it in a sheet that the Claude app shows, or choose "Send to widget" in another app's share menu or text menu.

Read the sheet before you send, because it says where the text goes. What you type or share can go to Claude, a connected app, or a site you allowed. Avoid entering sensitive information like passwords or verification codes. Custom widgets are in beta on the Pro, Max, and Ultra plans.